**Q: Is `created_at` in Anthropic's compliance activities a Unix epoch number? I was about to parse it as an integer.**

Parse it as a string. In the example response for `GET /v1/compliance/activities`, the Compliance API endpoint that lists activities, the timestamp appears like this:

```json
"created_at": "2019-12-27T18:11:19.117Z"
```

The value gives the date as year, month, and day, followed by a `T`, then the time with three fractional-second digits and a trailing `Z`. An integer parser will fail on it. On activity types such as `workspace_spend_limit_updated`, `created_at` is typed as an optional string, so your code should also handle an activity that arrives without it.